Managing OpenTelemetry destinations programmatically on Claude Platform on AWS relies on AWS identity: you sign the Admin API calls with AWS credentials, and permission to manage destinations comes from your IAM policy. A destination is the configured OTLP endpoint to which spans are sent. The workspaces named in a call must be your AWS account's workspaces in the same Region that receives the call, so a workspace in another Region can't be included. Send the signed calls to `https://aws-external-anthropic.{region}.api.aws`.